**One request or two? I need to halt a Claude Managed Agents run and hand it a different task, using the Python SDK.**

One request is enough. In Claude Managed Agents (beta), you steer a session by sending it events. A `user.interrupt` event stops the agent while it runs, and a `user.message` placed after it supplies the new direction. List both in the `events` array of a single `client.beta.sessions.events.send` call, with the interrupt first. As written here, the interrupt carries nothing but its `type`:

```python
client.beta.sessions.events.send(
    session.id,
    events=[
        {"type": "user.interrupt"},
        {
            "type": "user.message",
            "content": [
                {
                    "type": "text",
                    "text": "Leave the refactor and update the changelog instead.",
                },
            ],
        },
    ],
)
```

The call returns once both events are queued, and the message starts the agent's next turn after the interrupted one ends.